Students in a coding bootcamp use a helper bot for questions about JavaScript libraries, and an instructor must decide which releases to paste into its prompt. She read that Claude Haiku 4.5 was trained on data up to July 2025 and planned to supply only newer notes.

Claude Haiku 4.5 has two dates, and she picked the later one. Its training data cutoff is Jul 2025. Its reliable knowledge cutoff is earlier, Feb 2025, and marks the date through which the model's knowledge is most extensive and reliable. A library version from May 2025 falls between the two: inside the training period, yet past the point of strongest knowledge.

Supplying release notes from Feb 2025 onward is the safer plan for Claude Haiku 4.5. Claude Haiku 5.5, the current Haiku model, has a reliable knowledge cutoff of Jun 2026.